If a request from a Claude Code cloud session or cloud scheduled task fails with a `403`, or with a DNS error like `ENOTFOUND`, one possible reason is that the host is missing from the cloud environment's allowlist. Look the host up in that list to find out. Not every blocked request's `403` explains itself, but a response that looks like this one settles the question:

```text
HTTP 403
x-deny-reason: host_not_allowed
```